Frame timing, the D3D pipeline, decoding and rendering of video, and scaling of quality and resolution stay with the SDK in one mode of custom UI for Zoom meetings on Windows. The surrounding choices go to the app: how the window is created, sized and placed, an active speaker view versus a gallery, custom toolbar and buttons, participant visibility and position via `SetPos`, and background color via `SetBkColor`. According to the Meeting SDK (Windows) skill in the partner-built Zoom plugin, that mode is the SDK-rendered approach using `ICustomizedVideoContainer`.